# Why a desktop driver refuses a point instead of clamping it

In the computer toolset of the Anthropic Python and TypeScript SDKs (beta), a driver is the subclass that turns tool calls into mouse and keyboard actions. Sooner or later it may receive a `coordinate` that lies outside the screenshot. Two responses are possible: move the point to the nearest valid pixel, or reject the call.

Clamping performs a click at a location Claude never selected. Rejecting with `ToolError` performs no click, and Claude reads the message and can send a corrected call. The bounds check therefore belongs in the conversion from screenshot pixels to display pixels.

```python
from anthropic.tools import ToolError

def to_display(coordinate: list[int]) -> tuple[int, int]:
    x, y = coordinate
    width, height = SCREENSHOT_SIZE
    if not (0 <= x < width and 0 <= y < height):
        raise ToolError(f"[{x}, {y}] is outside the {width}x{height} screenshot")
    return x * DISPLAY_SIZE[0] // width, y * DISPLAY_SIZE[1] // height
```

`SCREENSHOT_SIZE` and `DISPLAY_SIZE` are `(width, height)` constants. TypeScript throws where Python raises:

```typescript
import { ToolError } from "@anthropic-ai/sdk/helpers/beta/toolsets";

function toDisplay(coordinate: number[]): [number, number] {
  const [x, y] = coordinate;
  const { width, height } = SCREENSHOT_SIZE;
  if (x < 0 || x >= width || y < 0 || y >= height) {
    throw new ToolError(`[${x}, ${y}] is outside the ${width}x${height} screenshot`);
  }
  return [
    Math.floor((x * DISPLAY_SIZE.width) / width),
    Math.floor((y * DISPLAY_SIZE.height) / height)
  ];
}
```

A missing point is a different case from an invalid one. In a `BetaComputerLeftClickInput`, `coordinate` is either `[x, y]` or empty (`None` in Python, null or undefined in TypeScript), and empty means a click at the cursor. The driver should skip the helper and click in place, still holding any modifier named in `text`, such as `"shift"`. When `left_click` completes and returns nothing, the confirmation Claude reads is "Clicked."